The founder of a small invoicing product normally works with an API key exported in her terminal. Today she wants to manage, from the command line, which automated jobs may reach Claude.

The Workload Identity Federation endpoints of the Claude Admin API need an `org:admin` token. With the latest `ant` CLI, she opens a shell reserved for administration, since the commands change environment variables, and uses it for both the sign-in and the requests:

```bash
ant profile list
unset ANTHROPIC_API_KEY
ant auth login --profile admin --admin
export ANTHROPIC_AUTH_TOKEN=$(ant auth print-credentials \
  --profile admin --access-token)
```

The list marks the active profile with an asterisk. She writes it down, because the sign-in makes `admin` the active profile and she must switch back later. The `unset` matters: as long as `ANTHROPIC_API_KEY` is set, the SDK and CLI choose the key over the token. After the export, both send the token on every call from this shell, regardless of the active profile.